`client.models` is the Models resource of the Anthropic Python SDK, and it has two methods. `list(**params)` sends GET `/v1/models` and returns a page typed `SyncPage[ModelInfo]`. `retrieve(model_id)` sends GET `/v1/models/{model_id}` and returns a single `ModelInfo` for the model ID that was passed.

```python
page = client.models.list(**params)      # SyncPage[ModelInfo]
info = client.models.retrieve(model_id)  # ModelInfo
```